**A snapshot and a history of train scores**

Choosing which transcripts deserve attention takes two views of the numbers: how each case scored on all metrics, and how each case has shifted over earlier rounds. In eval hill-climbing on a Claude-powered app, the analyzer subagent gets the first view from `results.jsonl` and the second from `trajectory/scores.tsv`. Each file is cut down to the train split's rows before it is passed along.